Someone who wants to follow how a site ranks in search, how much traffic it gets and whether its pages are indexed can do that inside Claude with a marketplace plugin. Rankings, traffic and indexing are the three things the plugin's listing says it tracks. The plugin appears in the Claude marketplace under the name SEO by Markifact, where SEO means search engine optimization.